**The same-endpoint rule for Resumable Messages**

Resumable Messages, a Claude API beta enabled with the `resumption-2026-10-08` header, ties a paused turn to the place where it stopped. The two endpoints in question are the Message Batches API and `/v1/messages`. A turn that paused in a batch should continue in a new batch, and a turn that paused on `/v1/messages` should continue there. Sending the resumption token across that line, in either direction, might make the request fail with `resumption_token_unusable`.